No beta header is needed when effort is set at the top level of a Claude API request. Anthropic's Python orchestration mode example, which builds default fan-out to parallel subagents around `claude-opus-5-6`, uses exactly that placement: each request carries the documented value `xhigh` at its top level. The value is defined among the file's constants under the name `EFFORT`:

```python
EFFORT = "xhigh"
```